`CLAUDE_CODE_OAUTH_TOKEN` holds an OAuth access token for claude.ai authentication in Claude Code. It serves as an alternative to `/login` for SDK and automated environments, and `claude setup-token` generates the token. When the variable is set, it takes precedence over credentials stored in the keychain. Claude Code ignores it in project and local settings.

```bash
claude setup-token
export CLAUDE_CODE_OAUTH_TOKEN="your-access-token"
claude
```